The best-effort webhook deduplication in Anthropic's claude-quickstarts Modal self-hosted sandbox demo, which remembers event IDs in a container's memory, is something that nothing in the demo depends on. Two other properties make it unnecessary for correctness. Claiming a work item from the self-hosted environment's queue is atomic on the server. A session's Modal Sandbox is get-or-create, meaning an existing live Sandbox for that session is reused and one is created otherwise.